**Q: After updating a Claude API federation rule, where in the response can I see the conditions an incoming OIDC identity has to meet?**

Look at `match`. The rule object returned by the beta Update Federation Rule endpoint (`POST /v1/organizations/federation_rules/{federation_rule_id}`) includes a `match` object with four fields: `audience`, `claims` (a map of names to strings), `condition` and `subject_prefix`. With placeholder values, it looks like this:

```json
{
  "match": {
    "audience": "audience",
    "claims": { "foo": "string" },
    "condition": "condition",
    "subject_prefix": "subject_prefix"
  }
}
```

All populated matcher fields must pass. When you set `match` in an update, it replaces the entire object, so include every matcher you want to keep. On well-known shared issuers (GitHub Actions, GitLab, Buildkite, Terraform Cloud, Google), the match must constrain tenant identity, and that requirement is re-checked on every update.